A `thinking` block that arrives with a tool call remains required during tool use on the Claude Messages API. Your code includes it in the `assistant` message of the next request, the one that returns the tool's result. The requirement holds even if the block's text is an empty string, as in this block from a `claude-opus-5-6` response:

```json
{ "type": "thinking", "thinking": "", "signature": "EosnCkYICxIMMb3L" }
```